**Which field controls which pane behavior in a Claude Code mod**

When several panes are open in Claude Code, each shows a tab, and a mod sets that tab's label with `title`. A pane that should receive keystrokes asks for keyboard focus with `focus`, and one that should go away when the user presses Esc sets `closeOnEscape`. Toast notifications in the terminal are held back by `holdToasts`, size requests go in `rows` and `columns`, and the whole-terminal request goes in `placement`. All seven are optional and sit next to `id` in the object passed to `$.ui.open`.

```javascript
await $.ui.open({ id: 'hello-tabs', title: 'Hello tabs', focus: true, closeOnEscape: true })
```